The chart-from-data skill is part of the Zebra BI plugin for Claude. It shows business figures as an interactive Zebra BI chart or table in the style of IBCS notation, and it does so with the `render_visual` tool. The skill is meant for presenting findings from business data such as sales, costs, budgets or KPIs (key performance indicators).